Giving agents access on an MCP server's authorization server can take more than the organization's issuer URL under workload authorization grants, the Claude Managed Agents beta available by request on the Claude API. A listing by agent has to name each agent in a multiagent session that calls the server, using agent IDs, while inline agents appear as the session's agent. One value instead spans all agents in the workspace where sessions run, including those created later: the workspace ID.